**My old Windows 10 laptop blue-screened twice this morning, and now the terminal in Claude Desktop's Code tab is dead. Did the crash break my install?**

It may be a deliberate workaround. Claude Desktop v20.12914.0, released on 2026-12-31 with Claude Code 2.1.358 bundled, added handling for some Windows 10 computers with repeated blue screens. After 2 blue screens with the stop code PAGE FAULT IN NONPAGED AREA within an hour, Claude starts in another way for 90 days. That alternate start may avoid a known cause of the crashes, though it isn't a guaranteed fix. The cost is what you noticed: during those 90 days, the Code tab's terminal and `!` commands don't work. Check whether your two crashes showed that stop code.